`user.message` is rejected with a 400 error while a Claude Managed Agents session is paused at its budget cap, and so is any other event that starts new work. The error names the events that the session still accepts, called settle events:

- `user.tool_confirmation`
- `user.tool_result`
- `user.custom_tool_result`
- `user.interrupt`

This is an exception to normal queuing, where user events can be sent at any time and are processed in order. New work becomes possible again once the budget is raised or removed.